Before the quarter closes, the finance lead at a landscaping-quote platform needs the company's own record of Claude spending checked against what Anthropic billed. So far a developer has done this by copying figures across by hand.

The task is cost reconciliation, meaning matching internal records with Anthropic billing, and it is one of the uses of Claude Platform's Usage and Cost API for finance and accounting teams. The API supplies the organization's historical cost data programmatically through `/v1/organizations/cost_report`, so a script can set it beside the internal figures. Calls need Admin API credentials, such as a Console Admin API key; a key scoped to a single workspace doesn't work. This API is legacy and supported for Claude Console organizations. If the script is being written from scratch, the Usage and Cost Analytics API (beta) is the recommended one.